A data analyst has to merge the check results for a set of designed proteins with a spreadsheet her team already keeps. The per-design CSV specified by the binder-gauntlet dossier template, from Anthropic's life-sciences GitHub repository, is built for that. It has one row per design, and the first column is the binder sequence so rows can be joined to whatever table lists the designs. Each reported quantity then gets its own column, with a self-explanatory name and units in the header. Example names include:

```
af2ig_ipae_mean
boltz_dockq_to_design_min
monomer_plddt
consensus_pass
homodimer_iptm
net_charge_pH7.4
```

Controls appear as extra rows. A `role` column tells them apart with the values `design`, `positive_control`, `scramble` and `decoy`.